**Q: I believe standard-plugin.md is the example to read if I want to see several component types working together in one Claude Code plugin. Correct?**

That is correct. In the plugin-structure skill of the plugin-dev toolkit (repository anthropics/claude-plugins-official), standard-plugin.md is described as a "Well-structured production plugin." It contains multiple components, specifically commands, agents, skills and hooks, and it shows integration between those components. The example also has a complete manifest with metadata, where the manifest is the plugin's `plugin.json` file, and a rich skill structure. It is one of three complete examples in the skill, alongside minimal-plugin.md, which has a single command, and advanced-plugin.md, which is enterprise-grade.